# Worked Example: Adapting the Zoom Plugin's Video Bot to Another Meeting

Suppose a developer takes the video bot from the Zoom plugin's Windows Meeting SDK guide (anthropics/knowledge-work-plugins) and points it at a different meeting. The bot streams a video file through a virtual camera, an `IZoomSDKVideoSource` implementation.

**What stays the same.** The program skeleton is kept: `InitSDK(initParam)` with `strWebDomain` set to `L"https://zoom.us"`, then authentication, then a loop of `GetMessage`, `TranslateMessage` and `DispatchMessage`, and `CleanUPSDK()` last. Authentication attaches a listener that triggers the join:

```cpp
CreateAuthService(&authService);
authService->SetEvent(new AuthServiceEventListener(&JoinMeeting));
AuthContext ctx;
ctx.jwt_token = L"your_jwt_token";
authService->SDKAuth(ctx);
```

The developer replaces the placeholder with a real JWT.

**What changes.** The bot joins as `SDK_UT_WITHOUT_LOGIN`, so its details live in the `JoinParam4WithoutLogin` reached through `joinParam.param.withoutloginuserJoin`. The developer edits `meetingNumber` and `psw` for the new meeting, and `userName` if the name `L"Video Bot"` should differ.

**What must not be flipped.** `isVideoOff` stays `false`, since video has to be on for the virtual camera to be used. The example sets `isAudioOff` to `true`.

**Stopping and resuming.** The SDK can call `onStopSend()` and later `onStartSend()`, so the developer applies the guide's flag pattern. Stopping lowers `running_` to tell the sending thread to end, and starting raises it and spawns a fresh detached thread:

```cpp
void onStopSend() override {
    running_ = false;
}

void onStartSend() override {
    running_ = true;
    std::thread([this]() { SendLoop(); }).detach();
}
```